A team's Claude application uploads files through the Anthropic SDK, and the team wants those uploads to show in its OpenTelemetry traces. If API tracing is the only thing configured, the uploads will be absent, because it does not record this category of other SDK requests. The fix is SDK tracing. It captures the uploads by itself, and it also captures them when API tracing runs next to it.